**From setup to publication with MakeBox Telegram Bot MCP: a walkthrough**

Someone who wants Claude's help drafting and publishing through a Telegram bot can use MakeBox Telegram Bot MCP, a Claude marketplace plugin. According to its listing, the plugin connects Telegram bots to Claude for safe drafting and publishing.

**Check who makes it.** The developer is MakeBox AI, and the plugin sits in the Verified developer tier. That tier is for plugins from developers whose identity Anthropic has verified.

**Begin at tg.makebox.ai.** The bot and the plan are set up there, and the listing names it as the place to start.

**Set up and manage the bot.** This is the work of telegram-bot-publishing, a component included in the plugin that operates through MakeBox. Its tasks are described in this order:

1. Connect the workspace.
2. Inspect the allowed destinations.
3. Prepare drafts.
4. Publish, and do so only after owner approval.

**Review before publishing.** Another included component, telegram-publishing-specialist, assists with authorized Telegram bot content. It reviews drafts and destinations, and that review comes before an owner-approved publication.

**Wait for the owner.** A prepared draft is not yet a publication. With telegram-bot-publishing, the publishing step follows the owner's approval, and telegram-publishing-specialist likewise works toward a publication that the owner has approved.